The `forecast` skill, part of the sales plugin in Anthropic's knowledge-work-plugins repository, writes the commit, best-case and pipeline narrative for a forecast call or a 1:1 with a manager. It reads the user's open opportunities, or an uploaded pipeline export, and its write-up also says what changed and where the risk is. The plugin's README gives this example request:

```
Write my forecast for this quarter
```